A genealogy service sends Claude Haiku 5.5 a reused 90,000-token bundle of parish records plus 20,000 tokens of new family notes. The developer's spreadsheet counts only the new notes as the prompt and assumes the cheaper price tier.

That estimate is wrong under Claude's prompt caching rules. On a model priced by prompt length, cache reads (reused tokens) and cache writes (tokens being stored) both count toward the request's prompt length. This request measures 110,000 tokens. Claude Haiku 5.5 has one price for prompts up to 100,000 tokens and another above that, so cache reads here cost $0.05 per million tokens instead of $0.01.

The caching multipliers also stack with other pricing modifiers, such as the Batch API discount, long context pricing and data residency. The spreadsheet should apply each modifier that the request uses together with the caching multiplier.